Every morning, Andre, a bike shop owner, asks Claude to look up part availability on a distributor's site, and he's tired of approving the sign-in with greasy hands.

He can set that login to "Always allow," one of two permission modes for Claude's saved logins (in beta, rolling out gradually on Pro, Max, and Ultra plans in the US). Claude can then sign in without checking first, though it may still ask occasionally. The permission covers only that site. The password is stored encrypted with a key that Anthropic holds, so if Andre loses his passkey, Claude can go on using the login.

The warning matters: in this mode Claude can both sign in and act on Andre's behalf on the distributor's site without his confirmation. He should choose it only for sites where he is comfortable with that much autonomy.